During an incident call, someone asks Grace, the on-call engineer at a travel-booking site, what the company's Claude throughput caps are. She has a terminal open, an API key in her environment and no time to write code.

A single curl command answers the question. On the Claude API, List Organization Rate Limits (part of the beta organization API) lives at `https://api.anthropic.com/v1/organizations/rate_limits`:

```bash
curl https://api.anthropic.com/v1/organizations/rate_limits \
    -H 'anthropic-version: 2026-10-21' \
    -H "Authorization: Bearer $ANTHROPIC_API_KEY"
```

The key travels as a bearer token in the `Authorization` header. The `anthropic-version` header, set here to `2026-10-21`, is optional for this endpoint. With no query parameters, Grace receives the organization's Messages API rate limits in one page, one entry per rate-limit group, and she can read the numbers from each entry's `limits` array.